# Code review: frontmatter for a Claude Code skill

A pull request adds a skill whose `SKILL.md` starts with this YAML frontmatter, the block of settings between `---` markers:

```yaml
---
name: my-skill
description: What this skill does
disable-model-invocation: Yes
allowedTools: Read Grep
---

Your skill instructions here...
```

**Comment on `allowedTools` (must fix).** Claude Code spells its field names as lowercase words joined by hyphens, so this one is `allowed-tools`. The mistake is easy to miss in testing, because a field that Claude Code doesn't recognize is ignored with no error message. As written, the line does nothing.

**Comment on `Yes` (no change needed).** This value is valid. Besides `true` and `false`, boolean fields take `yes`, `no`, `on`, `off`, `1` and `0`, and letter case doesn't matter for them. Switching to `true` is only a style choice.

**Note for later edits.** One field breaks the hyphen pattern: `when_to_use` is written with underscores. If someone adds it, spelling it `when-to-use` would produce an unrecognized name that gets ignored in the same silent way.

**Approved version.** It sets four fields, each on its own line, with the Markdown instructions after the closing marker:

```yaml
---
name: my-skill
description: What this skill does
disable-model-invocation: true
allowed-tools: Read Grep
---

Your skill instructions here...
```